**Work that fans out across agents**

Some jobs break into pieces that a number of agents can take on, progressing phase by phase. Others are conceived from the start as a team of agents. On Claude Platform, the mechanism for both is called dynamic workflows, and it belongs to Claude Managed Agents (beta). A developer choosing it should also plan a session budget, because each participating agent uses tokens.